**Showing the latest sessions, for one project or all (Python Agent SDK)**

Getting the ten latest agent sessions of a project takes no sorting code in the Python Agent SDK. Results arrive newest first, ranked by their `last_modified` time, so index 0 is the most recently modified session and `limit=10` keeps the ten newest. Passing a project path as `directory` narrows the search to that project, and omitting it covers every project. The function that does this is `list_sessions()`.

```python
from claude_agent_sdk import list_sessions

one_project = list_sessions(directory="/path/to/project", limit=10)
all_projects = list_sessions(limit=10)

for session in one_project:
    print(f"{session.summary} ({session.session_id})")
```